Above-default effort levels belong in a latency test on the Claude API, alongside the levels below the default. Effort sets how many tokens a Claude model spends, and a sweep covers both directions within the levels that the model accepts. A higher level is a lever that costs money, so whatever it adds per task is counted against the cost limit set for the workload.